**What's the catch with a bash tool in a Claude API agent? It seems to cover everything.**

The coverage is real: a bash tool gives Claude broad programmatic leverage, and with it Claude can perform almost any action. The catch lands on your harness, the code that executes Claude's tool calls. All it receives is an opaque command string, and that string has the same shape whatever the action is.

A harmless `grep`, a `git push`, and `bash -c "curl -X POST ..."` all arrive looking structurally alike. The harness has no action-specific hook, so gating one action, giving it custom UI, auditing it, or running it in parallel becomes hard. Actions that need such handling are the ones to promote to dedicated tools.